**Design note: where Claude's shell commands run**

*Context.* A service gives Claude shell access through the Claude API's bash tool (`bash_20250124`). The tool is client-executed: Claude asks for a command in a `tool_use` block, the service runs it, and the output goes back in a `tool_result` block.

*Who supplies the sandbox.* The service does. Anthropic provides no hosted sandbox for client-side tools such as bash or the text editor, so isolation exists only if we build and operate it.

*Trust level.* Every command is model output and is treated as untrusted. The design applies these controls:

- **Isolation.** Commands execute in a separated environment. A container, a VM or a restricted user account are the options, and this service uses a container.
- **Allowlist.** A command runs only if its executable appears on a list of permitted programs.
- **No shell operators.** Input that includes `&&`, `|`, `;`, backticks or `$()` is rejected.
- **Bounds.** Each command gets a timeout and resource limits.
- **Logging.** All commands are recorded, without exception.

*Alternative rejected.* A blocklist of dangerous programs was proposed in place of the allowlist. It was dropped because a blocklist is not a sufficient defense for this tool.

*Session ownership.* The Claude API keeps no state between requests, so it does not hold a shell open for us. The service maintains the shell session across turns of the conversation. The same rule would apply to the filesystem if the text editor tool were added later: the files that Claude edits live in storage that the application keeps.